In the PaperOffice plugin for Claude, the rule for e-signatures is that "Signatures stay with people". Claude's part is to send the signing request. The signer's part is to sign on the signing page, using an SMS code. PaperOffice, a document management system with a plugin in the Claude marketplace, includes this split in the safety description on its listing.